`assistant` and `compact_boundary` messages were deprecated as input in version 0.3.345 of the Claude Agent SDK for TypeScript. The deprecation covers passing either type to a `query()` prompt stream or to `streamInput()`. As of that release such messages produce a warning, and the release note stated that a later version will refuse them. To continue an existing chat, an app uses `resume` instead.